# Tuning OpenTelemetry export in Claude Code

Claude Code's OpenTelemetry monitoring has several environment variables that govern attribute size, timing and error reporting.

**Size.** Some attributes carry content: model responses, tool content, system prompts and raw API bodies. `CLAUDE_CODE_OTEL_CONTENT_MAX_LENGTH` caps their length in UTF-16 code units, and the truncation marker counts toward the cap. The default is 61440, which is 60 KB. A lower value cuts telemetry volume. A higher value is appropriate only when the telemetry backend accepts attribute values larger than 64 KB. The variable needs Claude Code v2.1.214 or later.

**Timing.** Three variables take milliseconds:

| Variable | What it times | Default |
|---|---|---|
| `CLAUDE_CODE_OTEL_FLUSH_TIMEOUT_MS` | Flushing pending spans | 5000 |
| `CLAUDE_CODE_OTEL_SHUTDOWN_TIMEOUT_MS` | The exporter finishing on shutdown | 2000 |
| `CLAUDE_CODE_OTEL_HEADERS_HELPER_DEBOUNCE_MS` | The interval between refreshes of dynamic headers | 1740000 (29 minutes) |

**Errors.** Diagnostic errors from the exporter, a Prometheus port collision for example, normally show up only with `--debug`. In a `-p` (non-interactive) or Agent SDK session, `CLAUDE_CODE_OTEL_DIAG_STDERR=1` sends them to stderr. This switch needs v2.1.179 or later.

All of these can go under the `env` key of a settings file:

```json
{
  "env": {
    "CLAUDE_CODE_OTEL_CONTENT_MAX_LENGTH": "30720",
    "CLAUDE_CODE_OTEL_SHUTDOWN_TIMEOUT_MS": "4000",
    "CLAUDE_CODE_OTEL_DIAG_STDERR": "1"
  }
}
```

OpenTelemetry monitoring reads its variables once at startup, so a running session keeps its startup values until `claude` is relaunched.